A sandbox container in the self-hosted Claude Managed Agents Docker Compose stack runs a session's tool calls and is short-lived. It exits about a minute after a turn ends, and a new container starts with the session's next message. For that reason, this command may show nothing:

```bash
docker ps --filter label=cma-server.sandbox
```

In that case, send the agent another message, such as a request to run `hostname`, and repeat the listing while it replies.